# Local session still runs, but the live connection ended after the host app signed out

Signing out of the Claude desktop app or an IDE that hosts a Claude Code session, or switching it to another Claude account, can leave local work running while the session's live connection stops. The cause is where the login token comes from: in a hosted session the app supplies it, and `/login` does not. When claude.ai refuses that token, Claude Code asks the app for a replacement. If the app reports that it is signed out or uses a different account, Claude Code ends only the Remote Control session.